Three rows with an identical label in a list of threads don't indicate a bug in Claude Managed Agents (beta). Within a workflow run, where a program written by the agent starts many other agents, several threads may report the same `agent_name`. A lookup table keyed on that name would merge them. Key it on `session_thread_id` instead, or on the SDK form: `SessionThreadID` for C# and Go, `sessionThreadID` for PHP, `sessionThreadId` for Java.